Linting and formatting changes to the Anthropic SDK for PHP each take a single command. A contributor formats with `./scripts/format` and lints with `./scripts/lint`. According to CONTRIBUTING.md in the anthropics/anthropic-sdk-php repository, the tool chosen for formatting is PHP CS Fixer, while the tool chosen for static analysis is PHPStan.

```sh
$ ./scripts/format
$ ./scripts/lint
```